Monorepos and other large repositories often hold folders that need no security coverage. When adding such a repository to Claude Security, the beta vulnerability scanning capability on Enterprise plans, avoid a scan of the full repository. Point the scan at the folders that matter and leave out the rest by setting a folder scope and excluding the unneeded folders. Claude remains able to draw on other parts of the codebase whenever it needs context.